**The External user type on the OAuth consent screen**

**External** is the user type that the OAuth consent screen must use for Claude Desktop on 3P's in-app Google sign-in when the Google Cloud project is not part of a Google Workspace organization. The sign-in, which gives users access to Google Cloud's Agent Platform (formerly Vertex AI), requests the scope `https://www.googleapis.com/auth/cloud-platform`. Google classifies that scope as sensitive, so an External app can be published beyond test users only after going through Google's OAuth verification process. That requirement is why Internal is strongly recommended for enterprise deployments.